A preclinical study comparison in Claude begins with a prompt that names the studies to compare and states what the user wants to understand about them. With a research platform such as Benchling connected, an opening prompt can read: "Summarize the study designs for ST042 and ST043 and how they're different, including a table indicating key differences. Link all my notebook entries and sources." Here ST042 and ST043 are the two studies, and the differences in their designs are the question.